**Q: Docker's disk is 100% full on self-hosted Claude Managed Agents (Compose). What do I delete, and how?**

Remove the volume of a session that you no longer need. List the volumes and pick one named `<project>-ws-<session-id>`, then find that session's container:

```bash
docker system df -v
docker ps --filter label=cma-server.session=<session-id>
```

Stop the container with `docker stop`, which removes it too. Stop the container of any session that is filling the disk in the same way. Then delete the volume:

```bash
docker volume rm <volume-name>
```

That last command erases the volume's files permanently, so copy anything you want to another disk beforehand. Restarting the database comes after the space is free.